**Text color not showing when a mod uses a backdrop**

With a backdrop active in the Claude Desktop app's Code tab, message text that a Claude Code mod colored can appear without that color. The app applies a text color over a backdrop only if the background under the words is solid or close to it. This holds whether the color came from the message's own key or from `Text` or `Heading`. The fix is a solid fill on each affected key of the `style` passed to `$.theme.set`, set with `backgroundColor` on `UserMessage`, `AssistantMessage`, and `ToolUse`, as in this JavaScript:

```javascript
UserMessage: { backgroundColor: '#1d5fd1', color: '#ffffff', radius: [18, 18, 4, 18], padding: 12 },
```